`ending_date` sets the exclusive end of a date range on `GET /v1/organizations/analytics/skills`, the Claude API's beta Get Skill Usage endpoint (Claude Enterprise plan, `read:analytics` scope). It is a UTC date in YYYY-MM-DD format and is valid only with `starting_date`. It can be at most 366 days after `starting_date` and at most today. If omitted, it defaults to today, a value resolved once when the first page is served and reused for the rest of the pagination sequence. This request covers February 2026:

```http
GET /v1/organizations/analytics/skills?starting_date=2026-02-01&ending_date=2026-03-01
```